**We keep a local copy of an eligibility list. What's the cheapest way to tell that Anthropic has put out a newer one?**

Ask for a single version and compare IDs. The Claude API's beta List Eligibility Lists endpoint sorts versions newest first, so `limit=1` returns only the latest. Every version of a list gets a new `id`, which means a different `id` from the one you stored signals that the newest version has changed.

```bash
curl -G https://api.anthropic.com/v1/user_profiles/eligibility_lists \
    -H 'anthropic-version: 2026-10-21' \
    -H 'anthropic-beta: platform-efs-attestation-2026-11-05' \
    -H "Authorization: Bearer $ANTHROPIC_API_KEY" \
    -d 'policy=efs_edc_20261119' \
    -d 'limit=1'
```

Replace the `policy` value with the policy attestation key of your list. This check works only for platforms that Anthropic has approved to call the endpoint.